The Commercial Legal plugin for Claude Cowork is one of twelve practice-area plugins for legal teams. It reviews vendor agreements, NDAs and SaaS subscriptions against a playbook, which can be written from the sales side or the purchasing side. The plugin also tracks renewals and cancel-by deadlines before they are missed, routes escalations to the right approver, and translates reviews into summaries that business stakeholders will read.